To have a Managed Agents deployment run on weekday mornings, a developer pairs the cron expression `0 9 * * 1-5` with an IANA time zone name such as `America/Los_Angeles`. Both values travel in the body of the Claude API's beta Create Deployment call, `POST /v1/deployments`, under the keys `expression` and `timezone`, next to `"type": "cron"`. The object that holds all three is named `schedule`:

```json
{"schedule": {"type": "cron", "expression": "0 9 * * 1-5", "timezone": "America/Los_Angeles"}}
```